Project specifications, strategic plans, and other business documents are often spread over team sites, communication sites, document libraries, and shared OneDrive folders. Claude can search these places, pull the information together, and analyze trends across several documents, as long as the user has permission to access them. OneDrive files don't need to be uploaded by hand for analysis. This comes from connecting a work or school account through Claude's Microsoft 365 connector.